Before his team adds any new tool to Claude, an engineering manager writes a short entry in the team wiki saying what comes with it and which outside site it reaches. A developer has asked for help with Cerebrium deployments, so the manager needs that inventory.

For the Cerebrium Skills plugin in the Claude marketplace, the "What's included" list has two entries. The first is Cerebrium Docs, which connects to cerebrium.ai. The second is a skill named `cerebrium`, described as being for any Cerebrium task. These fit the plugin's summary, which promises official Cerebrium agent skills and a hosted docs MCP.

His wiki entry can therefore be brief: the plugin has two components, Cerebrium Docs and the `cerebrium` skill, and Cerebrium Docs is the one listed with a connection, to cerebrium.ai.